A quality manager wants a root-cause investigation started on a defect report that never says which dimension or spec the part violated. Under the NCR (nonconformance report) contract of the claude-for-manufacturing plugin in anthropics/claude-plugins-official, the investigation stops there. The `ncr-writeup` skill emits the NCR, the `root-cause-capa` skill consumes it, and `root-cause-capa` blocks when `requirement_cited` is null.

The reason depends on a flag. When `requirement_not_locatable` is true, the skill blocks with a pointer back to `ncr-writeup`, because nonconformance is always against a requirement. When the flag is false, it also blocks, this time because the producer did not follow its own rule: the contract allows a null `requirement_cited` only together with that flag. In both cases the manager needs an NCR that cites the violated requirement before the chain can proceed.